**Revenue by region should be a row in the income statement that `edgartools` returns, right? I can't find it.**

It isn't there. Segment and geographic revenue lives in the notes to the financial statements (ASC 280), not in the primary statements. The segment note is where concentration and regional shifts show up. The `edgartools-sec-data` skill in Anthropic's Research Desk workshop locates it by searching the filing's plain text for a heading:

```python
text = filing.text()
for marker in ["Segment Information", "revenue by geographic", "Disaggregation of Revenue"]:
    idx = text.find(marker)
    if idx != -1:
        print(text[idx : idx + 3000])   # the note's tables follow the heading
        break
```

The loop tries the markers in order, stops at the first one it finds, and prints 3,000 characters starting from that point.